Hookify, a Claude Code plugin in Anthropic's claude-plugins-official repository, applies its rules without a restart. A new rule file, or a change to an existing one, takes effect on the next tool use, since the hookify hooks are already loaded and read the rules at that point. The `/hookify` command file advises testing rules immediately after creating them, and it has Claude tell the user "Rules are active immediately - no restart needed!"